**Reference Briefing: The Super.com Listing and Its Four Tools**

*Location.* The Super.com listing appears in the Claude marketplace at claude.com/marketplace/plugins/super-com, where an "Add to Claude" link is shown beneath the name.

*Tagline.* "Compare hotels and find the lowest rate."

*Purpose.* The integration lets users look for Super.com hotel deals from within Claude.

*Tools.* A tool is a named function that an integration exposes to Claude. The Super.com integration lists exactly four:

```
get_rates_for_hotel
get_lowest_price_for_hotel
get_rates_for_city
get_experiences_for_city
```

All four names begin with `get_`. Two of them refer to a single hotel and two refer to a city. The word "rates" appears in one hotel tool and one city tool, `get_rates_for_hotel` and `get_rates_for_city`. The remaining hotel tool, `get_lowest_price_for_hotel`, echoes the tagline's mention of the lowest rate, while the remaining city tool is `get_experiences_for_city`.

*Requests it supports.* The listing describes two things a user can ask. A user can request the cheapest room at one particular hotel, or can request a price comparison covering a whole city to locate the best value.